The deploy finished, a block of values scrolled by, and a junior backend developer is about to close the terminal. She should copy those values first. After deployment, the AWS CDK stack in anthropics/riv2025-long-horizon-coding-agent-demo (the archived re:Invent 2025 demo) prints six outputs, and its infrastructure README says to save them because the later deployment steps need them.

`EcrRepositoryUri` is where Docker images get pushed. `EcsClusterName` and `EcsServiceName` identify the ECS cluster and service. `EfsFileSystemId` is the ID of the EFS file system. `LogGroupName` names the CloudWatch log group. `AnthropicApiKeySecretArn` is the ARN (AWS resource identifier) of the secret whose value she must set by hand.

The follow-up steps use them directly: the secret ARN for storing the API key, the ECR URI for tagging and pushing the image, and the cluster and service names for `aws ecs update-service`.